Convinced that some tests never ran, a developer at a comic-book publisher keeps rerunning a diagnostic and hunting for a way to force the skipped ones. The publisher's editorial assistant uses an MCP tunnel in Claude Enterprise that was just moved behind an HTTP forward proxy.

Nothing needs forcing. In the output of the tunnel client's `doctor` command, the `path` lines start with `SKIP` because the `auth` check is what tests the connection. A passing run has those `SKIP` lines in it.

The rest of each `path` line still counts. For both `relay.anthropic.com` hostnames, the line has to name the forward proxy, and the hostname's `auth` line has to start with `OK`. Where a hostname has no `path` line naming the proxy, the check has failed: set the proxy's address for the tunnel client, remove any matching `NO_PROXY` entry, apply the change and rerun `doctor`.